Adjusting a Claude workspace's limits on two rate limit groups, such as Claude Opus 5.5 and Claude Opus 4.x, takes two requests, since an update addresses one group at a time. Inside each request, several limiter types can change together, provided the `limits` array holds at least one `{type, value}` entry and never lists a type twice. Whether the aim is to store an override or remove one, the Rate Limits API endpoint is the same: `POST /v1/organizations/workspaces/{workspace_id}/rate_limits/{rate_limit_id}`. It needs Admin API credentials and isn't available on Claude Platform on AWS.